# Worked example: a weekly scorecard for a Claude Cowork rollout

An administrator on the Enterprise plan wants one page that shows whether the Claude Cowork rollout is working. She organizes it around three questions whose answers should improve every week. The figures below are illustrative.

**Column 1: Are people using it?** Her target is the gap between "has access" and "has delegated a task". Activation rate is logged-in users divided by licensed users, so 120 logged in out of 200 licensed gives 60%. She adds weekly actives by cohort, return rate (week-2 retention) and days from training to first real task.

**Column 2: How deeply?** This column separates completing work from just chatting. She lists sessions per active user, uptake of advanced features (connectors, skills and plugins), help-session participation and champion-to-user touchpoints. Champions are enthusiastic adopters who help their peers.

**Column 3: Is it paying off?** Time saved is not enough here, since the question is whether Cowork handles work that matters. She records self-reported hours re-allocated per week, named wins per cohort, workflows now running on Claude and a cost-to-value comparison.

**Supporting data.** The Analytics API, which is limited to the Enterprise plan, helps with the first two columns. Its org-wide summaries place Cowork's daily, weekly and monthly active users (DAU, WAU, MAU) beside the Chat and Claude Code figures, so she can compare adoption across products. Its skill and connector rankings show, entry by entry, the number of Cowork sessions that invoked each one.